Anyone looking for the current technical focus and proposal strategy for Model Context Protocol (MCP) transports can find them on GitHub at https://github.com/modelcontextprotocol/transports-wg. The mission statement hosted there offers context only, since the charter fixes the scope and the repository cannot expand it. This repository belongs to the group that delivers transport proposals, implementation evidence, guidance and SEPs, the agreed solutions presented to Core Maintainers: the MCP Transports Working Group.